**Q: New to this. How do I call bump-plugin-shas from my own workflow?**

Check out your repository with `actions/checkout@v4`, then reference the `bump-plugin-shas` action from anthropics/claude-plugins-community by its path. The action's README says to always pin to a commit SHA and never to `@main`, so replace `<PINNED-SHA>` with a real commit. The README's example workflow runs on the cron schedule `'23 7 * * *'` and also allows manual runs through `workflow_dispatch`:

```yaml
name: Bump Plugin SHAs
on:
  schedule:
    - cron: '23 7 * * *'
  workflow_dispatch:

permissions:
  contents: write
  pull-requests: write

jobs:
  bump:
    runs-on: ubuntu-latest
    steps:
      - uses: actions/checkout@v4
      - uses: anthropics/claude-plugins-community/.github/actions/bump-plugin-shas@<PINNED-SHA>
        with:
          marketplace-path: .claude-plugin/marketplace.json
          max-bumps: 20
```